When diligence findings need to become a disclosure schedule, measured against the threshold in the purchase agreement, Claude for Legal users run `/corporate-legal:material-contract-schedule`, known as the Material Contracts Schedule Builder. For a unanimous written consent in the team's house format, with a search of precedent, they run `/corporate-legal:written-consent`, the Board Consent Drafter. The two agents are part of the `corporate-legal` plugin in Anthropic's `anthropics/claude-for-legal` repository. A lawyer verifies each document and takes professional responsibility for it.